A platform administrator named Owen rolled out a plugin with several commands and now wants a breakdown of where the commands run in Claude Code come from. He filtered his logs for a plugin category and got no results.

No such category exists. In Claude Code's OpenTelemetry export, the `claude_code.user_prompt` event reports a command's origin in `command_source`, which takes one of three values when a command is present: `builtin`, `custom`, or `mcp`. Commands provided by a plugin report as `custom`.

Owen can group by `command_source` for the three-way split, remembering that his plugin's commands sit in the `custom` group. To tell them apart within that group he needs the `command_name` attribute, which shows plugin command names only when `OTEL_LOG_TOOL_DETAILS=1` is set and otherwise collapses them.